Granting Claude Platform on AWS access to your KMS key means naming one AWS service principal in the key policy for your customer-managed encryption key (CMEK). Where the name comes from matters: one received in a chat or an email must never go into the policy, and only the name Anthropic publishes in its documentation is acceptable. That published name produces the entry `"Principal": {"Service": "aws-external-anthropic.amazonaws.com"}`.